**`aws_review` data retention mode for an EFS customer's project**

`aws_review` is the data retention mode with which a platform creates an end customer's Amazon Bedrock project for Enterprise Frontier Safeguards (EFS). The AWS CLI sets it at creation:

```bash
aws bedrock create-project \
  --name example-co \
  --data-retention mode=aws_review \
  --region us-east-1
```

The response includes the project's ID and ARN, and the platform keeps both for later onboarding steps. The project belongs to that end customer alone. Reusing a project, or a user profile, for a different end customer is never allowed.